A dashboard that reads `actor.email` from per-user usage or cost reports, or `summaries` from the activity summaries response, needs updating before it calls the Claude Enterprise Analytics API on Claude API version `2026-10-21`. Neither field exists in that version. The user's email comes from `actor.email_address`, and the activity summaries are found under `data`.